**When an unreviewed site action can run**

Once Claude Code's built-in safety check has ended, review of Claude's site actions in the built-in browser of Claude Desktop on third-party (3P) falls to the organization's model provider. This holds in Manual, Accept edits, and Auto mode, where Auto mode is available. Normally, an action lacking a review either pauses for user approval or is not carried out. In **Manual** and **Accept edits** mode, though, some actions can go ahead unreviewed on sites that appear in `builtinBrowserAllowedDomains`. That exception applies when `builtinBrowserDefaultDomainPolicy` has the value `block`.